A cloud security engineer at an online marketplace reviews access in Orca Security and trims permissions that people no longer need. Claude Enterprise is missing from that review, so she keeps a separate list of who has which access.

Orca Security's integration with the Claude Compliance API extends its unified platform to Claude Enterprise. It gives security teams visibility into Claude identities, access, AI workspaces, and the sensitive data within them. She can use it to surface risk, enforce least privilege (each identity keeps only the access that it needs), and track compliance.

To retire the list, she asks the Primary Owner to enable the Compliance API from Organization settings > API. Owners can open that page and create a key limited to their own organization, but they don't see the toggle. She then connects the instance using the Orca Security setup guide.